# Data retention and the advisor tool

A request that uses the advisor tool involves two models. The executor carries out the task, and the advisor reads the conversation and returns a plan or course correction. Retention rules have to be checked for the second model too.

The feature itself is eligible for zero data retention. The advisor's output comes back in the API response, and nothing is stored server-side after that response. The tool is in beta on select models, and it is offered on the Claude API, on Claude Platform on AWS and on Claude Models on Google Cloud (Anthropic managed).

That eligibility carries a restriction for a group called Covered Models, of which Claude Opus 5.6 is one. A Covered Model requires 30-day data retention, with one exception: organizations that qualify to use it with zero data retention. The requirement follows the model into the advisor role, so naming Claude Opus 5.6 only as the advisor does not avoid it. When the organization or workspace falls short of the requirement, the request fails.

Three cases follow for an advisor set to Claude Opus 5.6:

| Situation | Outcome |
| --- | --- |
| The organization or workspace has 30-day retention | The requirement is met |
| The organization qualifies to use Covered Models with zero data retention | The 30-day requirement does not apply |
| Neither holds | The request fails |

The third case has a direct remedy, which is to name Claude Opus 5.5 (`claude-opus-5-5`) as the advisor. Claude Opus 5.5 is outside the Covered Model group, and every executor that accepts Claude Opus 5.6 as an advisor also accepts Claude Opus 5.5, so the executor can stay as it is.